**Common mistakes late in an eval hill-climb, and their corrections**

Hill-climbing tunes a Claude-powered app against a fixed eval, normally one change per round. In `/claude-api hillclimb` runs, the later rounds and the write-up invite four errors. A "bucket" below is a group of failures with a shared cause.

**Mistake: writing a fourth round of content for a bucket that ignored the first three.**
If those three rounds looked correct and the bucket did not respond, open that bucket's rubric and read it again before drafting anything further. The grader may be the problem.

**Mistake: editing the rubric and carrying on with the old scores.**
A rubric change calls for three actions: re-grade everything, put a number on how much the scores shifted, and decide with the app's owner whether the earlier rounds still stand.

**Mistake: fixing a long tail one dimension at a time.**
When about a dozen dimensions each cause two or fewer failures and the tuned artifact covers none of them, run a breadth pass: draft minimal coverage for all of them in parallel and apply it in one round. Ten serial rounds would cover less than that single pass. Setting aside one-change-per-round is intentional here. The dimensions do not depend on one another, the goal is to get coverage rather than to attribute gains, and each dimension alone is too small to produce a measurable score change.

**Mistake: pasting transcripts into the PR description.**
The closing text report, whether it is a PR description or a markdown file, stays short. It is a companion to `report.html`, the generated per-case report, and sends readers there for transcripts and case detail rather than repeating them inline.